**Q: Host key error in Claude Desktop SSH, no review button. Now what?**

It depends on what the error offers. If Claude Desktop names a command or a setting, do what it says, but trust a host key only if the key's fingerprint matches the machine's own.

Move to a terminal in any of these three cases:

- Desktop shows no button, command or setting.
- Desktop shows `Couldn’t show the new key`.
- Desktop refuses the key again.

To check from a terminal, connect to the machine with `ssh` on your computer and read what it says about the host key. On Windows, use PowerShell, because Desktop doesn't use the `ssh` in Git Bash or WSL.